**`inputSchema` in an MCP tool definition**

`inputSchema` is a JSON Schema attached to each Model Context Protocol (MCP) tool in a `tools/list` response. It defines the input parameters the tool expects, which enables type validation and documents which parameters are required and which are optional. In this protocol version 2026-07-28 example for `weather_current`, `location` is required, while `units` is optional and defaults to `metric`:

```json
"inputSchema": {
  "type": "object",
  "properties": {
    "location": {
      "type": "string",
      "description": "City name, address, or coordinates (latitude,longitude)"
    },
    "units": {
      "type": "string",
      "enum": ["metric", "imperial", "kelvin"],
      "description": "Temperature units to use in response",
      "default": "metric"
    }
  },
  "required": ["location"]
}
```